**`sra_geo_fetch.py` and GEO SuperSeries**

`sra_geo_fetch.py`, the GEO/SRA download tool in the nextflow-development skill of the bio-research plugin, handles GEO SuperSeries automatically. A SuperSeries is a GEO series that contains multiple SubSeries. Given a GEO ID, the tool works in three steps: it detects that the ID is a SuperSeries, it finds the BioProject accession linked to that series, and it fetches all SRA runs from that BioProject.